Returning a departing employee's seat to the pool in Claude Enterprise happens when the member is removed, if they had a seat. Removal through the Admin API works by user ID, so a script that knows only an email address resolves it first, in the Python SDK with `client.organization.users.list(email="departing@example.com")`. The `id` in that response goes into the removal request, `DELETE /v1/organizations/users/{user_id}`. The API cannot remove a member who holds an administrative role.